Two developers compare notes. One registered a command-line invoice generator with no server so users could log in with Claude accounts, and the other is registering a tutoring marketplace that has a back end. The first remembers finishing with one click, and the second finds a longer path.

Both are creating OAuth apps for signing in with Claude (a Beta Service) in the Claude Console, and both must select the checkbox that accepts the Linked Identity Terms, the terms for signing in with Claude, on behalf of their organization.

After that, the client type decides the clicks. The invoice generator is a public client, which sends no credential, so it ends with **Create**. The marketplace is a confidential client: its developer clicks **Continue**, then **Skip for now**, and sets up client authentication afterward on the app's **Client authentication** tab.